Everything at a trade-show booth rental company lives on Microsoft Azure, and its developer wants Claude to draft floor-plan summaries without leaving that cloud. He needs a product name to request access to and a size cap for his input validator.

The product is Microsoft Foundry, the platform for reaching Claude on Microsoft Azure. Although it sits on Microsoft's cloud, it is Anthropic-operated, and like the other cloud platform APIs it integrates with the provider's billing and IAM (identity and access management).

For the validator, Microsoft Foundry supports Messages and Token Counting requests of up to 32 MB. The 128 MB figure for those endpoints belongs to the first-party Claude API and should not be copied over. Since feature availability differs by platform, he should check the Claude in Microsoft Foundry documentation for supported features and the current limit.